Encrypt first, write second: that is the order Anthropic follows for Sealed Safety Data bound for a customer's bucket on Claude Platform when the customer has supplied a key. The data is encrypted under the customer's own key before it lands in the customer's storage. This behavior applies to a workspace that uses Enterprise Frontier Safeguards (EFS), a beta feature, and has a customer-managed encryption key (CMEK) attached.